Knowing how and when to apply AI tools is a requirement Anthropic places on the founder who orchestrates them, warning that the work "doesn't happen on autopilot." For those who use AI's research, automation and agentic coding capabilities effectively, it names two gains: leverage well beyond what headcount would imply, and most of their time and bandwidth freed for work that matters. Both the warning and the gains are stated in Chapter 02 of "The founder's playbook: Building an AI-native startup."